**Q: Can I paste `https://api.example.com:8443/v2` into the allowed hosts for my Claude API vault secret?**

That form isn't accepted, so use `api.example.com` alone. On the beta endpoint `POST /v1/vaults/{vault_id}/credentials`, an `environment_variable` credential with `networking` of type `"limited"` takes an `allowed_hosts` array, which lists the destination hosts of the outbound requests that the secret is substituted into. Each entry must be a bare hostname, an IPv4 address or a `*.` wildcard. URLs, ports, paths and IPv6 addresses aren't accepted. The list can have up to 16 entries. This example shows the three valid forms:

```json
"networking": {
  "type": "limited",
  "allowed_hosts": [
    "api.example.com",
    "192.0.2.1",
    "*.example.com"
  ]
}
```